`BetaLimitedNetworkParams` is the Anthropic Java SDK class that configures limited networking for a Claude Managed Agents cloud environment (beta). Its builder has two boolean options shown here: `.allowPackageManagers(true)`, which allows package managers, and `.allowMcpServers(true)`, which allows MCP servers. The built object is handed to the `.networking(...)` method of `BetaCloudConfigParams.builder()`, the cloud environment's configuration builder.

```java
BetaCloudConfigParams.builder()
    .networking(BetaLimitedNetworkParams.builder()
        .allowPackageManagers(true)
        .allowMcpServers(true)
        .build())
    .build()
```